**Create model API key: the Atlas button for Voyage AI access**

**Create model API key** is the MongoDB Atlas button that starts issuing a credential for Voyage AI models. You reach it by signing up for an Atlas account or logging in, opening your Atlas project, and selecting **AI Model APIs** in the navigation bar. After clicking it, give the key a name and click **Create**. Claude Platform developers use this route because Anthropic offers no embedding model of its own. Voyage AI by MongoDB is a third-party provider of embeddings, which are numerical representations of text for measuring semantic similarity.